**Q: What names does cma-dispatcher expect for the template, pool and service account? I was going to leave the sandbox pods on the `default` service account.**

That plan fails, because `cma-dispatcher` refuses `default` as the ServiceAccount of the sandbox pods it runs for Claude Managed Agents sessions. Three flags share the default name `cma-sandbox`: `-sandbox-service-account` names that ServiceAccount, `-sandbox-template` names the SandboxTemplate that the direct path (`-claim-mode direct`) builds Sandboxes from, and `-warm-pool` names the SandboxWarmPool that SandboxClaims check out from. The flag `-token-audience`, the audience of the pods' projected tokens, defaults to `cma-dispatcher`. The flag `-namespace`, the namespace of the sandboxes, defaults to the one in the service-account mount. Each also has a matching variable, such as `CMA_DISPATCHER_SANDBOX_SERVICE_ACCOUNT`.